`external_key.failed` and `external_key.recovered`, which Claude Platform organization webhooks (beta) send about customer-managed encryption keys, might both go missing in two situations. One is an outage or timeout at your key management service (KMS), because an outage isn't a refusal. The other is when keys at several organizations start to fail at about the same time. In that case the cause might be Anthropic or a cloud provider, and the emails Anthropic usually sends about key failures and recoveries might be missed too.